`authorization_response_iss_parameter_supported` is `true` in the discovery document for signing in with Claude (beta). Four neighboring fields complete the description of the supported OAuth flow:

| Field | Value |
| --- | --- |
| `grant_types_supported` | `authorization_code`, `refresh_token` |
| `response_types_supported` | `code` |
| `response_modes_supported` | `query` |
| `code_challenge_methods_supported` | `S256` |

Only the grant types offer more than one value. These values can change while the feature is in beta.